Claude Cowork, Anthropic's product for handing tasks to Claude, can be used in two ways: with a Claude account or through the customer's own cloud provider. For the second route, Anthropic names three platforms that give access to Claude. They are Amazon Bedrock, Gemini Enterprise Agent Platform and Microsoft Foundry.